On Docker Compose, judging a test load of a self-hosted Claude Managed Agents backup comes down to reading its output. An error calls for correcting the problem and rerunning the unchanged load command. Success shows as the two lines `DROP DATABASE` and `CREATE DATABASE` followed by no error. The finished test leaves a `_restored` database behind, which this command removes:

```bash
docker compose exec -T postgres sh -c 'psql -U "$POSTGRES_USER" -d postgres -c "DROP DATABASE ${POSTGRES_DB}_restored"'
```